**Where do I paste our provider API key in the Enterprise Admin Console?**

Nowhere. The Enterprise Admin Console, the Anthropic-hosted place where you manage your Claude Desktop 3P configuration, has no field for API keys, bearer tokens, or passwords, and you shouldn't enter them. If it recognizes an API key, token, or secret anywhere in the configuration, it refuses to save it.

There is one exception: the client secret of a Google Desktop-app OAuth client. The console accepts it in the settings for Google sign-in to your inference provider or to a managed MCP server. For other secrets, install a helper script on each device and give the console only the script's path.